# Annotated code: choosing a recovery action in Python

An agent loop that uses Message Threads (Messages API beta, header `message-threads-2026-08-12`) needs a rule for each thread error. The function below is plain Python with no SDK calls. It takes the `error` object from a failed response and the newest response `id` that the loop holds, and returns the name of an action. "Replay" means sending the full conversation, from your own copy, in a new request with `"thread": {"type": "create"}`.

```python
def next_action(error, sent_id, latest_id):
    code = (error.get("details") or {}).get("error_code")
    if code == "thread_not_found":
        return "replay"
    if code == "thread_already_continued":
        return "continue_from_latest" if latest_id != sent_id else "replay"
    if code == "thread_continue_in_flight":
        return "wait_or_replay"
    if code == "thread_fingerprint_mismatch":
        return "restore_fixed_fields_or_new_thread"
    if code == "thread_unsupported_request":
        return "remove_feature_or_drop_thread"
    return "raise"
```

**`thread_not_found`** is the only 404 here, and a replay is its recovery.

**`thread_already_continued`** (400) depends on what the loop holds. `sent_id` is the `previous_message_id` that was rejected. With a newer `id` in hand, the loop continues from it. If the newer response never arrived, the loop replays.

**`thread_continue_in_flight`** (400) offers two options: wait until the other request finishes and continue from the `id` of its response, or replay.

**`thread_unsupported_request`** (400) may name the feature in `error.details.unsupported`. Drop that feature or drop `thread`, and for an unfamiliar value send without `thread`.

**The final `raise`** matters because some thread 400s have no `error_code`. Examples are a continue request with no `previous_message_id` and one that sends `system` or `tools`. This is also why the first line reads the code with `.get`.